**When server-side fallback is the right fit**

Server-side fallback (beta, Claude Messages API) retries a refused request on another model inside the same call. It suits four situations. The developer wants a single request to yield an answer even when the first model declines. The developer would rather not maintain a current list of fallback models. The developer has tested one particular model and wants that model to take over. Or the code reaches the API over HTTP or from a language that has no SDK.